The `x-api-key` header still works for passing a Developer API key (a secret created in the Claude Console) on a direct HTTP request to the Claude API, but it is the legacy method. It serves as a substitute for `Authorization: Bearer YOUR_API_KEY`, not as a companion to it. Each request should contain just one of the two headers.